**Reaching 1M tokens of context with the 4.6 models in Foundry**

Sonnet 4.6 and Opus 4.6 can run with a 1M token context window in Claude Code on Microsoft Foundry, but they are not among the models that get it by default. The larger window comes from a change to the value of `ANTHROPIC_DEFAULT_SONNET_MODEL` or `ANTHROPIC_DEFAULT_OPUS_MODEL`: the deployment name gains the suffix `[1m]`. In PowerShell, with `{deployment}` replaced by a Sonnet 4.6 deployment name:

```powershell
$env:ANTHROPIC_DEFAULT_SONNET_MODEL = "{deployment}[1m]"
```